Each time Luis, a budget analyst, opens Claude Desktop on his agency Mac, a message appears that begins "Ask your IT administrator to put every Claude setting in this Mac's machine profile". A colleague with an older copy sees different wording: on Claude Desktop versions earlier than 19.9903.0, a box begins "Claude's settings on this Mac need attention from your IT administrator".

Both messages have one cause in a Claude for Government deployment. The Mac has a user-level configuration profile that sets keys the computer-level profile doesn't set.

Luis passes the message to his IT administrator, who can resolve it in either of two ways: copy those keys into the computer-level profile, or remove the user-level profile. Once the change is on the Mac, Luis fully quits Claude Desktop and opens it again so that it reads the corrected configuration.